Lovable lets anyone build software through conversation, with no engineering team required. Anton Osika is the company's co-founder and CEO. According to Anthropic's Problem Solvers page, which features Lovable among six companies building on Claude, millions of people were already on the platform two months after it launched.